`client.beta().sessions().events()` supplies both calls that a Rust client needs for a lossless reconnect to a Claude Managed Agents (beta) session stream. The reconnect has three parts: open the stream again, read the history, and skip every event whose ID you have already handled.

```rust
let events = client.beta().sessions().events();
// 1. Open the stream again.
let mut stream = events.stream(&session.id).await?;
// 2. Read the history.
let history = events.list(&session.id).auto_pager();
// 3. Skip the event IDs already handled.
```